**Setting `keep` explicitly**

`keep` is the parameter to set explicitly on the `clear_thinking_20251015` strategy when one codebase calls more than one Claude model class. Each class has its own default for preserving earlier thinking: Claude Sonnet 4.6 keeps all prior thinking, for example, while Claude Haiku 4.5 keeps it only for the turn in progress. Including the strategy overrides that default. It is part of context editing, in beta on the Claude API with the `context-management-2025-06-27` header.